A readable label like "Example vault", a key-value pair like `{"environment": "production"}` and timestamps like `2026-03-15T10:00:00Z` all describe a vault in the sample response of `GET /v1/vaults/{vault_id}`, a beta Claude API call. A vault stores credentials for agents in Claude Managed Agents. The label is found in `display_name`, the key-value object in `metadata`, and the two timestamps in `created_at` and `updated_at`.